**Q: I assumed a distributed Claude Code command should just exit when the GitHub CLI isn't installed. Isn't that what plugin-dev's graceful degradation example does?**

No, that example keeps going. The graceful-degradation pattern in the marketplace-considerations reference of the command-development skill (plugin-dev, anthropics/claude-plugins-official) detects which features are available and collects them in a string:

```bash
FEATURES=""

if command -v gh > /dev/null; then
  FEATURES="$FEATURES github"
fi

if command -v docker > /dev/null; then
  FEATURES="$FEATURES docker"
fi
```

It then tests `echo "$FEATURES" | grep -q "github"`. A match means full functionality with GitHub integration. Without `gh`, the command runs with reduced functionality, warns "Limited functionality: GitHub CLI not installed" and tells the user "Install 'gh' for full features". The rest of the command adapts its behavior to whatever features were found.